# Design Note: Evaluating Sandbox Providers for the Claude Agent SDK

**Why a sandbox.** Placing the Claude Agent SDK in a sandboxed container yields four things: process isolation, resource limits, network control, and an ephemeral filesystem. The criteria below are for comparing providers.

**Operator.** With sandbox-as-a-service, the provider runs the infrastructure. With self-hosting, we receive software and run it ourselves. Docker, gVisor, and Firecracker are self-hosted options.

**Cold start.** We measure from "create a sandbox" to "ready to accept the first request." Ephemeral patterns, which create containers on demand, need that interval to be under a second. Long-running patterns, whose containers persist, can accept a slower start.

**Storage.** Some providers offer durable volumes and others only ephemeral disk. The difference matters for hybrid sessions, where containers spin down while idle and restore state later. That pattern needs durable storage, which may sit in the sandbox itself or alongside it.

**Pricing.** Billing comes per second, per request, or as a flat hourly charge. Bursty ephemeral workloads pair well with per-second pricing, and long-running sessions pair well with hourly pricing.

**Networking.** For regulated environments, the features to check are custom egress rules, outbound proxies, and private VPC peering.

**Runtime.** Whichever provider wins, the container must include the language runtime of the SDK in use: Node.js 18.14+ for the TypeScript SDK, or Python 3.10+ for the Python SDK.

| If our pattern is | We prioritize |
| - | - |
| Ephemeral | Sub-second cold start, per-second billing |
| Long-running | Hourly billing |
| Hybrid | Durable storage in or beside the sandbox |